When a VS Code window reload interrupts a Claude Code tab and no reply is coming, the restored tab shows a note under its last message, starting with version 2.1.285. The same version widened when Claude in the panel can see the Problems panel's current errors and warnings: at any time, where before it was only right after a file edit. That ability comes from a new on-demand diagnostics tool.